**We replay logged conversations as regression tests against Claude Sonnet 5.6, thinking blocks included. The tests run as fresh requests under a test user. Will the prefix check reject them as foreign?**

A fresh request or a different user isn't a reason to fail. The prefix check, which confirms that the content before each thinking block matches what was there when Claude produced it, looks only at content. Sessions, IDs, and users are ignored. A brand-new request that carries the same `system`, `tools`, and earlier messages passes, and so does a fork that continues one history in a different direction. What can fail is a log that altered the content, for example a test harness that rebuilds the system prompt or rewords a tool before replaying.